**Q: New to vision work. My inputs are crowded dashboard screenshots and some blurry, flipped scans. How does Claude Fable 5 cope?**

Both kinds of input match its vision improvements. Relative to Claude Opus 4.8, Claude Fable 5 reads dense technical images, web applications, and detailed screenshots with substantially higher accuracy, and it often spends fewer output tokens doing so.

For the poor-quality scans, tools are the relevant part. Claude Fable 5 is trained to use bash and crop tools to deal with images that are flipped, blurry, or noisy. To draw on that training, make a bash tool and a crop tool available in your harness alongside the images.